`AnthropicExceptionFactory` chooses which concrete subclass of `AnthropicApiException`, the exception for non-2xx responses, the Anthropic C# SDK uses, and it chooses by HTTP status. The specific options are `AnthropicBadRequestException`, `AnthropicUnauthorizedException`, `AnthropicForbiddenException`, `AnthropicNotFoundException`, `AnthropicUnprocessableEntityException` and `AnthropicRateLimitException`. If none of those fits the status, the factory falls back to `Anthropic4xxException` or `Anthropic5xxException`, and failing that to `AnthropicUnexpectedStatusCodeException`.